# Reading Zoom SDK result codes

Zoom SDK logs serve two purposes: they help a developer diagnose issues while building, and they support escalations to Zoom support. Both uses are covered by "SDK Logs & Troubleshooting", a reference in the `general` skill of the Zoom plugin (`partner-built/zoom-plugin` in Anthropic's knowledge-work-plugins GitHub repository). The reference also contains a short table of codes, some shared by every platform and some tied to one.

Five numeric codes apply to all platforms. Code 0 means success, which the table marks as "Success (NOT error!)". Code 1 is a generic error, code 2 indicates an invalid argument, code 3 an invalid token and code 4 a timeout. Zero also has its own row among the common issues: a reported "error code 0" may actually be a success, so the advice is to check the SDK docs, because 0 often means success.

The remaining entries are platform-specific. Windows has two numeric ones: 8 says that the SDK is not authorized, and 100000400 says that the meeting join failed. The mobile entries are named values. On iOS, `MobileRTCMeetError_Success` signals success. On Android, `MEETING_STATUS_INMEETING` means in meeting.

For collecting the logs themselves, the reference defers to Zoom. It tells readers to always use the official log retrieval guides for current instructions. The Meeting SDK guide is at https://developers.zoom.us/blog/msdk-log-retrieval-instructions/ and the Video SDK guide is at https://developers.zoom.us/blog/vsdk-log-retrieval-instructions/. Should those addresses be unavailable, the fallback is a search for "zoom sdk log retrieval".